`group.claude_tag_user_id` is a field in the rows returned by Get Cost By Dimension (`GET /v1/organizations/analytics/cost`), a beta endpoint of the Claude API. It holds the Slack user ID of the member that Claude Tag (Claude in Slack) usage is attributed to, such as `U0123ABCDEF`, and is not a claude.ai user ID. The field is filled only when `claude_tag_user_id` is in `group_by[]`. It is null outside Claude Tag and for Claude Tag usage with no single user, such as `monitoring` or `proactive` usage Claude initiated, so per-user rows can total less than all Claude Tag cost. It cannot be combined with `group_by[]=rbac_group_id` or the `rbac_group_ids[]` filter.